Node.js 22+ is required only by the TypeScript version of the SDK helpers that run self-hosted workers for Claude Managed Agents. TypeScript also expects to find `unzip` and `tar` on `PATH`, whereas the Python and Go SDKs extract archives with their standard libraries. One dependency is common to every language: `/bin/bash` must exist at that exact location, because the helpers do not consult `PATH` to find it.